A market analyst wants Claude to dig through her company's customer database and the wider web for a report on churn. The database integration can also edit records, and she plans to walk away while the work runs.

Research on Claude fits the job, since it deeply investigates queries by searching through hundreds of internal and external sources. During the research process, Claude can invoke tools from her connectors automatically without further approval. Her database is attached through a custom connector (a link to a remote MCP server), so three precautions apply. She should disable any tools that can take write actions in external applications, which the "Search and tools" menu allows. She should review Claude's approval request carefully and know which tools she is permitting. She should also consider the impact of Claude sending a large number of requests to the connector.